Every question in a podcast network's test set gets asked many times over, yet always against the same episode index, which a Claude prompt generated once for each prompt version. The scores barely wobble, and the producer trusts them.

That trust is misplaced, and the `/claude-api hillclimb` workflow for tuning a Claude app against a fixed eval checks for it before the first round. The repeated runs, called reps, all read one build of the index. Their confidence intervals therefore describe only the noise of scoring that fixed build. How much the index itself differs from one generation to the next was sampled a single time per variant, so no gate in the loop can see it, and it can be the larger noise term.

To expose it, rebuild the baseline index two or three times from the unchanged prompt and score each build the same way.